**I pasted my pairing code on the Claude Tag setup page and it says our Slack workspace is already connected to a different organization. I thought a workspace could be linked to several Claude orgs at once?**

It can't. A Slack workspace pairs with only one Claude organization at a time, so the console rejects the code when the workspace is already paired elsewhere. Check any other Claude organizations your company has; when there's more than one, the existing pairing is often in a test or trial org. An Owner in that organization has to disconnect the workspace before you can pair it with yours, and disconnecting permanently deletes the workspace's Claude data, including its memory, channel configurations, sessions, and routines set up in its channels.